**Q: I shrink my screenshots before sending them to Claude. Can I pass the returned coordinates straight to the mouse?**

No, you must convert them first. Anthropic's May 2026 computer use guide explains that the Claude 4.6 family (Opus 4.6, Sonnet 4.6, Haiku 4.5) and Opus 4.7 return click coordinates in the display resolution you specified for the resized screenshot. The developer has to scale them back to the actual screen resolution before executing the click:

```python
# Your screen is screen_w x screen_h
# You sent a screenshot resized to display_w x display_h
scale_x = screen_w / display_w
scale_y = screen_h / display_h

screen_x = int(api_returned_x * scale_x)
screen_y = int(api_returned_y * scale_y)
```

Anthropic warns that every click will be consistently offset if you forget this step, or if `display_width_px` and `display_height_px` don't match the dimensions of the image you sent.